Working with the API Connectors of a Zoom sub account can mean listing them, fetching one, creating, updating or deleting one, and reading or changing its private key. One classic OAuth scope brings all seven of those APIs together for sub accounts: `apiconnector:master`, filed under Conference Room Connector (CRC). The Zoom plugin for Claude, in the GitHub repository anthropics/knowledge-work-plugins, lists it in the `classic-scopes.md` file of its oauth skill.